A 401 response is the cue to refresh the `org:admin` token you exported to `ANTHROPIC_AUTH_TOKEN` for a Claude Console organization. The token is short-lived and has no automatic renewal in that variable. Begin by rerunning the export:

```bash
export ANTHROPIC_AUTH_TOKEN=$(ant auth print-credentials \
  --profile admin --access-token)
```

Should requests keep returning 401, sign in again using exactly the `ant auth login` command you ran originally, for example `ant auth login --profile admin --admin`, and follow it with the export once more.